An interactive session raised from `low` to `high` for one difficult question stays at `high` afterward unless something lowers it again. On Claude Sonnet 5.5 this follows from how a per-message effort change works: the new level holds across all subsequent turns and ends only when a newer change takes its place. To return, add a change to `low` once Claude has answered. The feature is in beta and works only with adaptive thinking.